`verify_charts()`, the Task 4 quality check in the initiating-coverage skill of Anthropic's financial-services repository (equity-research plugin), ends with a verdict that depends on two conditions. All four mandatory charts must be present, tracked in `all_mandatory_present`, and the number of chart PNG files in `chart_files` must be between 25 and 35. If either condition fails, the function prints the failure message.

```python
if all_mandatory_present and 25 <= len(chart_files) <= 35:
    print("✓ VERIFICATION PASSED - Ready for Task 5")
else:
    print("✗ VERIFICATION FAILED - Review missing charts")
```